A developer building a logistics planner has written a twelve-step procedure into the system prompt, telling Claude exactly how to weigh delivery windows, truck capacity and driver shifts. The plans follow the steps faithfully, yet they miss shortcuts that a dispatcher would spot.

Anthropic's prompting guidance for current Claude models (Claude 4.6 and later models and Claude Haiku 4.5) recommends general instructions over prescriptive steps. A short request such as "think thoroughly" often yields better reasoning than a step-by-step plan written by hand. The reason is that Claude's own reasoning frequently goes beyond what a person would have prescribed.

For the planner, the change is to keep the description of the problem and its constraints, drop the scripted procedure, and ask broadly:

```text
Think thoroughly about how to assign these deliveries to the available trucks.
```